A developer at a tutoring marketplace builds a back-office screen that lists the platform's user profiles. To show only those under enforcement, she fetches everything and sorts it herself, and she is unsure which fields the beta version of the resource returns.

The beta user profiles resource in the Anthropic TypeScript SDK changed in version 1.18.0 (2026-12-07). It stopped sending a beta value by default, and it took the same fields as the generally available resource plus `policy_attestations`. The enrollment URL method was kept.

The release also gave the beta resource `programs`, `enforcement_status` and `enforcement_actions`, a filter on enforcement status when listing, and eligibility list methods to list, retrieve and download. On 1.18.0 or later, she applies the enforcement status filter to her list call and displays `enforcement_status` and `enforcement_actions` for each profile.